Marketing coordinator Elena finished a deck in Claude, and her client wants to edit it in Google Slides. She is about to rebuild it slide by slide.

The deck is an artifact made from a template, meaning she started it from one of Claude's starting points for shareable work. For such artifacts she clicks "Export." The available formats depend on the type:

- **Docs** export to Word, PDF, Markdown, and Google Docs.
- **Decks** export to PowerPoint and PDF, or go straight to Google Slides as editable files.
- **Designs** export as a .zip, PDF, PowerPoint, or standalone HTML, or go straight to another tool.
- **Animations** export as MP4 video.

Elena sends the deck to Google Slides, where it arrives editable. Legacy artifacts, those made in a chat before September 16, 2026, differ: they use controls at the top of the artifact panel.